For a library's book reservation system, a solo developer wants a coding agent that implements each endpoint with its own hands. It should not farm work out to other agents, but it may ask a second model for direction when a design choice is hard.

Claude Managed Agents (beta) covers this with an advisor, a model that the session's primary thread consults mid-turn. Enabling the advisor is not the whole job. In the `multiagent_20261001` block, `subagents` and `workflows` are on by default, so both must be disabled explicitly. In the Python SDK:

```python
agent = client.beta.agents.create(
    name="Backend engineer",
    model="claude-sonnet-5-6",
    system="You implement backend features end to end.",
    multiagent={
        "type": "multiagent_20261001",
        "advisor": {"type": "enabled", "model": "claude-opus-5-6"},
        "subagents": {"type": "disabled"},
        "workflows": {"type": "disabled"},
    },
)
```

The agent runs on `claude-sonnet-5-6` and can consult `claude-opus-5-6`. The SDK sets the `managed-agents-2026-04-01` beta header automatically on this call.